The address xmemo.dev is what the XMemo plugin for Claude connects to. That connection is made by a component in the plugin called Xmemo, which appears first among the included items on the plugin's Claude marketplace page. XMemo itself is presented there as a memory layer for AI agents, giving Claude a memory that belongs to the user.